**Stalled tool calls on self-hosted Managed Agents workers**

Claude Managed Agents (beta, header `managed-agents-2026-04-01`) can run sessions in a self-hosted sandbox, where a worker on your own host claims work items and executes tool calls. Two kinds of tool call can appear to stall there, and they have different explanations.

The first kind is a custom tool call that never returns. Its telltale sign is the session's state: the session sits `idle` with a stop reason of `requires_action`. For a custom tool call, that state has two possible causes. The call may need your tool confirmation before it can proceed. Alternatively, nothing is serving the tool, meaning that no worker and no client handles calls to it.

The second kind is a call to a wrapped MCP server, that is, an MCP server whose tools your worker reaches through an MCP client. Such a call can hang. When the MCP client has no timeout, the hung call turns into an error tool result only once a backstop fires. A backstop is a fallback limit that ends the wait when you have set no limit of your own.

How long that takes depends on the SDK that the worker is written with. Python and Go workers fall back on the worker's tool call limit, which fires after 325 seconds. A TypeScript worker falls back on the MCP SDK's default request timeout, which fires much sooner, after about a minute. An identical hang in an MCP server therefore produces its error result after more than five minutes on a Python or Go worker and after roughly sixty seconds on a TypeScript one.